**Dynamic registration or our own client: how does the form differ?**

*We haven't picked yet. For a tunneled MCP server in Claude Enterprise, what changes in Tunnel OAuth configuration between letting Claude register itself and registering a client by hand?*

Those are the two choices with this connector setting, and they differ in three places.

With dynamic client registration, **Registration endpoint** is required despite its optional label. An example is `https://auth.abc123.tunnel.anthropic.com/oauth/register`. **Requested scopes** is also limited: each scope has to be among those that Claude registers, which come from the MCP server's `401` response or, if that names none, from `scopes_supported` in its protected-resource document.

With your own OAuth client, **Registration endpoint** must be blank, and the Owner enters the client ID when adding the connector.